After pushing a new setting to the laptops at her architecture firm, Ines finds that the small line of firm text above Claude's message box never appears. The program behind it runs fine by hand. She searches `main.log` in the logs directory on one laptop for `sessionStatusLine` and finds an entry reading `Failed to parse managed config`.

In Claude Desktop on third-party (3P), `sessionStatusLine` is the key that turns on the status line. An entry saying `Failed to parse managed config` or `was not applied` means Claude Desktop rejected the whole key. A `Failed to parse` entry also says what is wrong, so Ines reads it and corrects the value. A valid value gives the program's full path in `command`, with no arguments or shell syntax:

```json
{ "sessionStatusLine": { "command": "/opt/example/bin/status-line" } }
```

She restarts Claude Desktop afterward, since repeated failures of one kind aren't always logged.